**One ceiling message, two situations**

A language-school chain gives every campus its own Azure subscription. Adding the newest campus in Anthropic's Verification Portal, where cloud accounts are linked, stopped at "Account limit reached". A week later the same words appeared while an admin was only repairing an old connection.

The portal caps how many accounts an organization can link on each cloud. The message means that the organization already has the most accounts it can link on the cloud that was selected. For the new campus, the admin contacts the account team or Anthropic support to link more.

The repair is a separate case. After a refresh says "Couldn't verify access", access is granted again through **Link account** with the same account. If "Account limit reached" shows up on clicking **Next** in that flow, contact Anthropic support and say that the account is already linked.